On her laptop, a systems administrator named Fatima has one bundle file containing a chain of three certificates and a private key. She is about to paste the whole file into a request so that Anthropic will trust her tunnel's gateway.

She has to cut it down first. The Create Tunnel Certificate endpoint of the Claude API (`POST /v1/tunnels/{tunnel_id}/certificates`) takes the body parameter `ca_certificate_pem`, a string with a PEM-encoded X.509 CA certificate. The value must contain exactly one certificate and no private-key material, and it can be at most 8KB (`maxLength` is 8192). Fatima should extract only the public CA certificate and put that text where the placeholder value stands:

```json
{
  "ca_certificate_pem": "ca_certificate_pem"
}
```

The endpoint belongs to the Tunnels API, which is in research preview, needs the header `anthropic-beta: mcp-tunnels-2026-06-22`, and may change without a deprecation period.